When should the spinner stop? A grant-writing app for nonprofits guesses with a timer: thirty quiet seconds and it declares the draft finished.

Claude Managed Agents (beta) states the answer in the session's event stream. A C# loop is done when a `BetaManagedAgentsSessionStatusTerminatedEvent` arrives. It is also done on a `BetaManagedAgentsSessionStatusIdleEvent`, with one exception: if `StopReason.Value` is `BetaManagedAgentsSessionRequiresAction`, the loop keeps reading. Log the idle event's `StopDetails` as well, because it can show a refusal.

```csharp
bool done = false;
await foreach (var e in stream.Enumerate())
{
    switch (e.Value)
    {
        case BetaManagedAgentsSessionStatusIdleEvent idle:
            Console.WriteLine($"Idle: {idle.StopReason.Type.Raw()} {idle.StopDetails}");
            done = idle.StopReason.Value is not BetaManagedAgentsSessionRequiresAction;
            break;
        case BetaManagedAgentsSessionStatusTerminatedEvent:
            done = true;
            break;
    }
    if (done) break;
}
```

The variable `stream` comes from `client.Beta.Sessions.Events.WithRawResponse.StreamStreaming(session.ID)`.